Five automatic retries, five identical rejections: the home-made retry loop in a wedding-seating planner is getting nowhere. Each attempt to the Claude API returns a 400 `invalid_request_error` saying that a `thinking` block has an invalid `signature` and "is bound to a different conversation." The developer finds a helper that rewrote guests' names in old messages, deletes it, and redeploys. The stuck chats still fail.

Both results are expected. Resending the same history fails the same way, and repairing the code that made the edit doesn't help a conversation whose history still contains the edit.

Such a conversation continues in one of two ways. The app can send the `thinking-binding-controls-2026-08-01` beta header with `thinking.block_binding.prefix_mismatch_behavior` set to `"drop_block"` on the retry and all later requests. Or it can strip the named block and every later `thinking` and `redacted_thinking` block, and keep them out.